At a logistics company, Kofi runs agents on Claude Managed Agents from Python. He has written his own tools for them: some start long jobs, and one rebooks freight. He wants asynchronous tool work configured where he defines his sessions, and he wants permissions set on an individual tool instead of in wrapper code he maintains.

Version 2.19.0 (2026-12-09) of the Anthropic Python SDK added a setting for each need. Managed Agents gained `async_tools` on sessions and on deployments, and it gained `permission_policy` on custom tools. The two live in different places: `async_tools` belongs to the session or deployment, while `permission_policy` belongs to the custom tool, such as Kofi's rebooking tool. Both arrived in the release that introduced async tools, so he needs 2.19.0 or later to find them in the SDK.